Before planning on a mid-conversation switch of Claude's effort level, check two things: whether the chosen model is supported on the chosen platform, and whether the request opts in to the beta. Support is limited to select models, and no platform lists the capability with any status other than beta. The opt-in string is `mid-conversation-output-config-2026-07-01`. Together these conditions describe per-message effort in the Messages API, which works by adding an empty-content `system` message that carries the new level, shown here as a Python dictionary:

```python
{"role": "system", "content": [], "output_config": {"effort": "low"}}
```